With the packages installed and her Google credentials file in place, a bakery owner is ready to start tagging supplier bills in Gmail. She wonders when she will be asked to sign in and whether her approval gets stored.

She starts the Accounting Email Listener, the Python script in the email-agent demo of the anthropics/claude-agent-sdk-demos repository, by activating its virtual environment and running the script:

```bash
source venv/bin/activate
python accounting_email_listener.py
```

On the first run, a browser opens for Gmail authentication, and she grants the necessary permissions there. The listener then saves the authentication token as `token.pickle` for future use. The new file that appears after that first run is therefore expected. It contains sensitive data, and she must never commit it to version control.